**Troubleshooting: a smaller Claude model did not make the task faster**

*Symptom.* An application on the Claude API moved to a smaller Claude model to cut waiting time, yet tasks take as long as before, or users wait longer to see anything.

*Background.* Smaller models usually have a shorter time to first token (TTFT, the wait until the first token arrives) and a higher output speed. Both figures describe the model. Neither one guarantees how long a whole task takes.

*Cause 1: more output.* If the new model writes several times as many tokens for the same job, the extra writing can consume the speed advantage. Compare output tokens per task for the old and new models.

*Cause 2: more calls.* In an agent loop, a model that needs additional calls to finish can lose what it gained on each one. The reverse also happens: a more capable model sometimes gets to the end in fewer turns.

*Cause 3: thinking comes first.* A model that thinks before producing output can show the user its first visible text later, even though its TTFT is shorter. TTFT and time to first visible output are separate measurements, so check the one your users feel.

*Fix.* Redo the comparison on your eval using seconds per completed task as the measure, and report output tokens per task next to it so that differences can be explained. Widen the candidate list too. Draw from the current Claude lineup on both sides of the model you started with, including larger models, since the quickest finish may come from one above it.